A hotel group has two services that show Claude Managed Agents replies as they are written: a guest chat in TypeScript and a staff tool on an SDK other than Python, TypeScript or Go. The developer is about to hand-write the text-stitching logic for both.

Only the staff tool needs that. The Python, TypeScript and Go SDKs ship an accumulator helper for live previews, which deliver text during generation. The helper implements the accumulate-and-reconcile pattern, so the guest chat can use it.

In other SDKs the pattern is applied manually to the generated event types. The staff tool creates an empty entry on `event_start` and appends `delta.content.text` under `(event_id, delta.index)` on each `event_delta`. When the buffered `agent.message` with the same `id` arrives, it discards the preview and renders the message. It closes any preview still unreconciled at `span.model_request_end`.